**I run diligence and spend my life in enormous document piles. Did handling long documents have anything to do with why Rogo picked Claude?**

It did. Strib Walker, Head of Product at the finance AI platform Rogo, told Anthropic that two things drew the company to Claude, and the first was long-context reasoning over the documents finance lives in. He listed data rooms, multi-year filing sets, transcript archives, and internal research libraries. In his words, "Reasoning effectively over a fully utilized context window is exactly what diligence and deep research demand." The context window is the material a model can take in at once. The second draw was artifact creation. Walker said Rogo had integrated Claude Opus 4.7 and Sonnet 4.6.